After extending an organization's Windows policy to Claude Code sessions in WSL (Windows Subsystem for Linux), an administrator needs a way to confirm that the managed settings actually took hold there. The check happens inside the WSL distribution itself, because that is where the session's process runs and resolves its settings. Start the Claude Code CLI in the distribution, then look at the line labeled `Setting sources`, which is printed by the `/status` command.